What do the unreadable ones have in common? A developer of a beekeeping advice app on Claude Models on Google Cloud (Anthropic managed) is sorting flagged messages that still return 404 after several later attempts.

How and when each message was sent can explain it. On this platform and on Claude Platform on AWS, a Safety Cases API message read (a request to read a flagged message) can return a lasting 404 when you sent the message:

* with a user profile,
* before the workspace started using its safety data bucket, or
* before message reads became available on your platform.

Other possible causes are that the message has expired, is no longer flagged, appears in none of your Safety Cases, or has no stored copy. For messages that remain unreadable, he can look for a Transcript in the Case bucket if the workspace has one, or turn to his own logs.